**What belongs on the global builder?**

*Question:* How many things do I need to set on `OpenTelemetrySdk.builder()` before registering it globally for the Anthropic Java SDK? So far I only pass my tracer provider.

*Answer:* Two, so one is missing. The first is the tracer provider, passed with `setTracerProvider`. The second is the propagator, the component that writes trace context into request headers, passed with `setPropagators`. OpenTelemetry for Java registers no propagator when you build it in code, which is why the W3C trace context propagator has to be named explicitly:

```java
OpenTelemetrySdk.builder()
    .setTracerProvider(tracerProvider)
    .setPropagators(ContextPropagators.create(W3CTraceContextPropagator.getInstance()))
    .buildAndRegisterGlobal();
```

Here `tracerProvider` is an `SdkTracerProvider` you built earlier. Run this registration before the first Claude API call that should be traced.